**One member on, three members off: a worked browser toolset entry**

Adding console reads and withholding press-and-hold actions takes just four lines of settings in a Claude API request. `read_console` is normally off, so it gets switched on. `left_mouse_down`, `left_mouse_up` and `hold_key` are normally on, so an executor that lacks fine pointer and key-hold support switches them off. Members such as `navigate` or `file_upload` are not mentioned, and they stay at their defaults. These overrides go in the `configs` object of the browser use tool:

```json
{"type": "browser_toolset_20260801", "configs": {"read_console": {"enabled": true}, "left_mouse_down": {"enabled": false}, "left_mouse_up": {"enabled": false}, "hold_key": {"enabled": false}}}
```